**Postmortem: a nightly pruning job broke a dream**

*Summary.* Our support-bot team uses dreams, a research preview feature of Claude Managed Agents. A dream is an asynchronous job that takes one memory store plus past sessions as inputs and produces a new, reorganized output store. One dream over 40 sessions ended as `failed` with `error.type` set to `input_session_unavailable`.

*Cause.* An unrelated scheduled job deleted old sessions while the dream was `running`, and one of them was among its inputs. That error type means an input session was deleted after the dream was created.

*The wrong assumption.* We knew that a dream never deletes or modifies its inputs, and we had seen a 400 response when someone tried to archive an active dream. From this we concluded that the inputs were locked. They are not: while a dream is `pending` or `running`, the 400 guard covers archiving the dream itself and does not extend to its inputs. Had the job archived or deleted the input memory store instead, the dream would have failed with `input_memory_store_unavailable`.

*What remained.* The output store persisted as-is, holding what the pipeline had written before the failure. We inspected the partial contents and then removed the store through the Memory Stores API. A `canceled` dream leaves its output store behind in the same way.

*Actions.*
1. The pruning job now skips any session or memory store that is an input to a `pending` or `running` dream.
2. Our alert text distinguishes the two "unavailable" errors from a third input-related type, `input_memory_store_too_large`, which is reported when the input store exceeds the pipeline's size limit.